ip-portfolio-analysis is the skill in the Patsnap IP Plugin for planning patent protection for a project or a company. It takes the user's own patent coverage and combines it with competitor activity across set dates and countries. From that combination it makes recommendations, including technical directions and patent groups. Patsnap makes the plugin, which is listed in the Claude plugin marketplace.